**How to Connect the healthcare Plugin's FHIR Server to an EHR**

These steps set up mcp-server-fhir, the experimental local FHIR connector from the `anthropics/healthcare` repository. It is meant for evaluation against test or sandbox FHIR servers and is not validated for clinical use.

1. Install the `healthcare` plugin. The server ships inside it and is already wired through `${CLAUDE_PLUGIN_ROOT}` in the plugin's `.mcp.json`, so no separate installation follows. There is no build step and no package to fetch, since node executes `src/index.mjs` directly using only its builtins.

2. Add an `env` block to the `"fhir"` entry in `.mcp.json`. `FHIR_BASE_URL` holds the FHIR R4 base URL, and `FHIR_CLIENT_ID` holds the SMART client ID that your organization registered with its electronic health record (EHR) system:

```jsonc
"fhir": {
  "command": "node",
  "args": ["${CLAUDE_PLUGIN_ROOT}/servers/fhir/src/index.mjs"],
  "env": {
    "FHIR_BASE_URL": "https://<your-fhir-r4-base>",
    "FHIR_CLIENT_ID": "<your-org's-SMART-client-id>"
  }
}
```

3. Call `connect()` with no arguments. The server reads those two variables and runs a SMART standalone login with PKCE (Proof Key for Code Exchange). On a desktop it opens the browser and listens on `localhost:53682/53683`.

4. In a headless or VM environment, use `FHIR_AUTH_MODE=manual`. `connect()` then returns the sign-in URL, and you complete the login by passing the pasted callback URL to `connect_complete`.

The login asks for the scope `user/*.rs` by default. One login covers the whole panel, with permission to read and search only. When a server does not advertise `permission-v2`, mcp-server-fhir negotiates its scope syntax down from v2 to v1.